**Q: Stub shapes for opening UI, copying, and notifications in a Claude Code mod test?**

A: Each stub, a hook registered with `on` that answers in Claude Code's place, returns an object under `value`. In a TypeScript test run with `claude plugin test`, these three answer `$.ui.open`, `$.ui.copy`, and `$.ui.notify`:

```typescript
on('ui.open', () => ({ value: { isPlaced: true } }))
on('ui.copy', () => ({ value: { isCopied: true } }))
on('ui.notify', () => ({ value: { isSent: true, channel: 'terminal_bell' } }))
```

The stub names drop the `$.` prefix. To check what your mod put in a notification, write the `ui.notify` stub with the parameters `($, e)`: the text is `e.text` and the title is `e.title`.